**Two Claude clients in one PHP process, only one should emit spans**

*So we've got a customer-facing client and a second one that runs a nightly batch of product-description rewrites. The nightly job floods our trace view. Both use the Anthropic PHP SDK with a global OpenTelemetry tracer provider. Is there an off switch for just the second one?*

There is. Pass `false` as the `openTelemetry` argument when constructing the client that shouldn't produce spans:

```php
use Anthropic\Client;

$client = new Client();
$quietClient = new Client(openTelemetry: false);
```

Route the nightly job's calls through `$quietClient`. The switch turns spans off for that one client and is chosen at construction. Your customer-facing `$client` is a separate object without the setting, and the globally registered tracer provider can stay as it is.